Suppose idle sessions in a Claude Code self-hosted environment should be freed after half an hour, while sessions held for leftover processes may stay up to 4 hours from the moment they went idle. On Claude Code v2.1.311 or later, start the runner like this, substituting `<writable-dir>`:

```bash
claude self-hosted-runner \
  --environment-secret-file /etc/claude/environment-secret \
  --base-dir '<writable-dir>' \
  --release-idle-session-min 30 \
  --hold-idle-file /var/lib/claude-hold/hold-idle \
  --max-hold-min 240
```

The 4-hour cap is `--max-hold-min 240`. No session gets held if that number isn't above the idle release time. Team and Enterprise plans have self-hosted environments in public beta.